A yoga teacher runs her studio alone. She wants one tool for sign-up forms, class bookings, payments and signed agreements, and she would like to set it all up by asking Claude.

The Paperform plugin, listed in the Claude marketplace at claude.com/marketplace/plugins/paperform, is aimed at this kind of work. Its listing opens with "Create beautiful forms that do more" and names what users can do with it: take payments and bookings, get documents signed, automate what happens next and analyse the responses. Those items match her list, from the first sign-up form to reading what students wrote afterwards. To get it, she opens the Paperform page in the Claude marketplace and uses its "Add to Claude" link, which opens in a new tab.